Read-only behavior with a single exception is how one Claude marketplace listing for government sellers describes its access. The exception is the management of the user's own alerts, which are saved searches that send new results by email. In the listing's words, "Managing your own alerts is the only thing it changes; everything else is read-only." The product described is Civic IQ, which offers sales intelligence on US state and local government.